**BrowserStack in the Claude Marketplace: An Overview**

BrowserStack is a testing plugin offered in the Claude marketplace under the listing name mcp-browserstack-com. Its tagline describes its scope in one line: "Plan, run, debug, and fix tests across web and mobile." The listing expands on that with four activities. Users can manage test cases, execute tests that are either manual or automated, debug failures, and receive suggested fixes.

The plugin works by linking the BrowserStack Test Platform to AI tools a team already has. The listing names three kinds: IDEs (integrated development environments, the editors in which developers write code), LLMs (large language models), and agentic workflows, in which an AI system carries out a series of steps. According to the listing, this arrangement means less context switching, because all project context stays in one place and actions can be triggered directly from the IDE or LLM.

Instructions are given in ordinary language. The listing says that plain English prompts can create test cases and test runs, launch sessions on real browsers and devices, run accessibility and visual checks, pull failure logs, and request AI root cause analysis, which is an AI-generated account of why a test failed. These capabilities span both web and mobile testing, and each one is reached through a prompt written in the connected AI tool.